Does a team that starts calling Anthropic directly have to go through review again when its company was already approved from a vendor's link? It doesn't, because the approval in hand extends to those requests. What remains is setting them up, and the instructions for that are the Finish setup steps on the main Enterprise Frontier Safeguards apply page. Enterprise Frontier Safeguards is a beta program, available under the company's agreement with Anthropic.